A logistics team prototyped its dispatcher copilot on the Claude API with Claude Opus 5.6, shrinking long shifts by summarizing the morning's messages and keeping the newest ones intact. Production will use the Messages API on Amazon Bedrock, and the team needs to know whether the model choice carries over.

The technique is keep-tail compaction, a beta feature under `compact-2026-09-04` that places recent turns word for word after a summary block. On Amazon Bedrock's Messages API it supports Claude Fable 5.1 and 5, Claude Mythos 5.1 and 5, Claude Opus 5.5, 5, 4.8 and 4.7, Claude Sonnet 5.5 and 5, and Claude Haiku 5.5.

Claude Opus 5.6 is absent from that list, as are Claude Fable 5.2, Mythos 5.2, Sonnet 5.6, Opus 4.6 and Sonnet 4.6. The team should choose a listed model, such as Claude Opus 5.5. Amazon Bedrock (bedrock-runtime) has a separate list.